A Google Cloud project that plans to give Claude PDFs through Managed Agents has to look at who manages the offering. With Claude Models on Google Cloud (Google managed), PDFs go through the Messages API, and base64-encoded data is the only permitted source. The offering that lists both Managed Agents and the Messages API for PDFs, for all models and without the base64-only condition, is Claude Models on Google Cloud (Anthropic managed).